# Decision guide: is sector-overview the right skill, and how should the report be scoped?

**Do you need a landscape report on a whole industry?** The `sector-overview` skill, which ships in the market-researcher agent plugin of Anthropic's anthropics/financial-services repository, writes comprehensive sector and industry reports on market dynamics, competitive positioning, key players and thematic trends. It fits four occasions: a client request, a sector initiation, a thematic research piece, or internal knowledge building.

**Which words invoke it?** Its description lists six trigger phrases: "sector overview", "industry report", "market landscape", "sector analysis", "industry deep dive" and "thematic research".

**What must be decided first?** The scoping step, which opens the workflow, settles five questions.

| Decision | Options |
|---|---|
| Sector / subsector | Which industry, and how narrowly it is defined |
| Purpose | Client report, internal research, pitch material or idea generation |
| Depth | High-level overview (5-10 pages) or deep dive (20-30 pages) |
| Angle | Neutral landscape or a thematic thesis, such as "AI infrastructure buildout" |
| Universe | Public companies only, or private companies as well |

**Is the reader a client?** If so, one more instruction applies. Claude is told to tailor the "so what", meaning the report's practical conclusion, to that client's specific situation. The skill gives three examples of such situations: M&A target identification (finding companies to acquire), competitive positioning and market entry. This tailoring instruction is conditional on the report being for a client.